**My MCP server needs about 45 seconds to boot, and my Agent SDK app gives up before it's ready. Can I make it wait longer?**

Yes. In the Claude Agent SDK, connections to stdio, HTTP, and SSE MCP (Model Context Protocol) servers passed in `options.mcpServers` time out after 30 seconds by default, which is shorter than your server's startup. Raise the limit with the `MCP_TIMEOUT` environment variable. Its value is in milliseconds, not seconds, so a 60-second limit looks like this:

```bash
export MCP_TIMEOUT=60000
```

This variable governs how long the connection may take. The time allowed for a running tool call is a separate setting, `MCP_TOOL_TIMEOUT`.